A team searching for a cheaper Claude configuration may finish its walk across models and effort levels and still feel the pull to test a few more pairings for reassurance. Those extra probes should not be run: when the walk's stopping condition holds, the current best configuration stands. For a team that wants data from beyond the walk's path, the search provides one approved route, which is the declared quality-reference cell.